# How to Adapt the Claude Cookbook Latency Notebook to Your Own Task

The Claude Cookbook notebook "Multi-agent teams under latency pressure and budgets" is Python starter code for experiments with latency incentives, built on the Messages API. It runs a lead agent with helpers in three arms: no clock, a shared clock plus a sentence saying time matters (pressure), and a shared clock showing a time budget. No task is built in.

1. **Learn the orchestration first if it is unfamiliar.** The Async multi-agent orchestration cookbook covers the lead-and-helpers structure that this notebook follows.
2. **Keep the timing pieces.** Retain `TeamClock`, `clock_line` and `stamp_elapsed`, along with `TIME_MATTERS`, the pressure sentence.
3. **Replace the task pieces.** Your own material goes into `TASK_TOOLS`, `make_task_handlers`, the two system prompts (`LEAD_SYSTEM` and `HELPER_SYSTEM`) and the question. The lead agent's call shows where the tools enter:

```python
tools=[*TASK_TOOLS, CREATE_SUBAGENTS, SEND_MESSAGE, WAIT_FOR_MESSAGE],
dispatch={**task_handlers, "create_subagents": create_subagents},
```

4. **Choose work with a real trade-off.** Thoroughness and speed must pull against each other. A task with nothing to trade produces the same picture in every arm.
5. **Measure with repetition.** Run each arm several times on your task and compare the wall-clock times.
6. **Read the answers.** Before you act on a faster arm, confirm that its output is still good enough for your purpose.

The notebook uses `claude-fable-5-1` by default. If you change `COOKBOOK_MODEL`, expect the effect to vary, since the approach has not been fully tested on Claude Opus 5 and earlier models.